Last month Devin, a backend developer, used Claude Code to close a single ticket and got the change through review. He wonders whether a second Anthropic workshop would just repeat that exercise.

It would not, because the two levels differ in scale. Anthropic's Claude Code, Level 1 workshop takes one ticket to a reviewed pull request. Claude Code, Level 2, subtitled "From One Change to Whole Projects," has each participant hand Claude Code a whole project of their own. For Devin that means bringing something larger than a ticket, such as a service he has been meaning to build. If he gets stuck during the 90-minute virtual session, Claude Code experts are on the call to answer questions and unblock him.